**Q: .NET developer here. Which package, which client type, and how do I unwrap the response for Claude on Bedrock's Messages API?**

Run `dotnet add package Anthropic.Bedrock`. For C#, that package supplies `AnthropicBedrockMantleClient`, the client for Claude in Amazon Bedrock on the `bedrock-mantle` endpoint. Set the region with the `AwsRegion` property at construction and send requests with `client.Messages.Create`.

```csharp
using Anthropic.Bedrock;
using Anthropic.Models.Messages;

var client = new AnthropicBedrockMantleClient(new() { AwsRegion = "us-east-1" });

var message = await client.Messages.Create(new()
{
    Model = "anthropic.claude-opus-5-5",
    MaxTokens = 1024,
    Messages = [new UserMessageParam { Content = "Hello, Claude" }],
});

foreach (var item in message.Content)
{
    if (item.Value is TextBlock block)
    {
        Console.WriteLine(block.Text);
        break;
    }
}
```

To unwrap the reply, loop over `message.Content` and test whether each item's `Value` is a `TextBlock`. This loop prints the first match.